**I quote clients per document. Rules of thumb won't cut it.**

*A customer hands me a specific equipment manual and wants a price for running it through Claude. "Typically 1,500–3,000 text tokens a page" is too loose to put in a quote. Is there something better?*

Run token counting on that manual. Token counting is the Claude API feature to use when you want a cost estimate for one specific PDF instead of a general per-page range. The typical figures (1,500–3,000 text tokens per page, plus up to 1,568 visual tokens for each page image) describe PDFs in general, while a given file's count depends on its own extracted text and page count. Price the resulting tokens at standard API rates, because Claude adds no separate PDF fee.